**Q: We can't save comments on Security posture anymore. Can I just clear the older attestations and start fresh?**

Check first whether you might need their comments. An attestation made on the claude.ai Security posture page before your comment-blocking data-handling settings applied might carry a hidden comment: a written answer that Anthropic still stores but the page does not display.

Clearing that attestation deletes the hidden comment. Attesting again carries a risk too. The page usually refuses such a save, but if it goes through, the comment can be deleted. Contact your Anthropic account team before clearing or re-attesting if there is a chance you will want the comment.